The return values of `client.Beta.Sessions.Events.Send` in the Anthropic Go SDK (beta namespace) are a result and an error. The streaming pattern for Claude Managed Agents assigns the result to the blank identifier `_` and tests the error in the same `if` statement. The agent's reply is then taken from the session's event stream, which was opened beforehand with `StreamEvents`.

```go
// params is an anthropic.BetaSessionEventSendParams
if _, err := client.Beta.Sessions.Events.Send(ctx, session.ID, params); err != nil {
    panic(err)
}
```